Changing a session in Zoom Events can mean creating, updating or deleting the session itself, adding or deleting reservations, setting up or editing polls and interpreters, or updating the livestream configuration. All of these operations appear under the same two classic OAuth scopes in `classic-scopes.md`, the Zoom plugin's reference file in anthropics/knowledge-work-plugins: the plain `zoom_events_sessions:write` and the `:admin` variant `zoom_events_sessions:write:admin`.